**Q: `schema_compilation_rate_limit_exceeded` on the Claude Messages API. Is my JSON schema malformed?**

That code is about timing rather than a complaint about the schema's contents. On `POST /v1/messages`, `schema_compilation_rate_limit_exceeded` (HTTP 429) means the JSON schemas in the request can't be compiled right now. The usual cause is that your organization has reached its schema compilation limit, though that is the common reason and not the only possible one.

Retry the request after the time given in the `retry-after` header of the response. The code itself is found in the response body as the value of `error.details.error_code`.